Fatima builds tools for a market research team. Her MongoDB search returns a list of article records, some with missing fields, and she needs one readable block of text to give Claude.

The `handle_user_query(query, collection)` function in the Claude Cookbook's March 2024 Python tutorial on retrieval-augmented generation (RAG) with MongoDB compiles that context string:

```python
get_knowledge = vector_search(query, collection)
search_result = ""
for result in get_knowledge:
    search_result += (
        f"Title: {result.get('title', 'N/A')}, "
        f"Company Name: {result.get('companyName', 'N/A')}, "
        f"Company URL: {result.get('companyUrl', 'N/A')}, "
        f"Date Published: {result.get('published_at', 'N/A')}, "
        f"Article URL: {result.get('url', 'N/A')}, "
        f"Description: {result.get('description', 'N/A')}, \n"
    )
```

Here `vector_search` is the tutorial's function that returns documents matching the query. Each result becomes one labeled entry with six fields, ending in a newline. Because every field is read with `result.get(field, 'N/A')`, a record that lacks one of them shows `N/A` in that position.